**Q: I figured the Ruby gem's errors hang directly off the `Anthropic` module, the way TypeScript has `Anthropic.RateLimitError`. Wrong?**

Wrong for Ruby, yes. A bare `Anthropic::RateLimitError` is a mistake, because the Anthropic Ruby SDK keeps its exceptions in a dedicated errors namespace. The correct name for a 429 from the Claude API is `Anthropic::Errors::RateLimitError`:

```ruby
rescue Anthropic::Errors::NotFoundError
  # 404
rescue Anthropic::Errors::RateLimitError
  # 429
rescue Anthropic::Errors::APIStatusError
  # other non-2xx responses
```

PHP has the same arrangement, with the rate-limit class at `Anthropic\Core\Exceptions\RateLimitException`. Java's classes are in the package `com.anthropic.errors`. The short form you remember belongs to TypeScript (`Anthropic.*`) and Python (`anthropic.*`), where the class name follows the prefix directly.